Poisson arrivals serve as the traffic model for estimating Claude API prompt-cache hit rate when request timestamps are missing and only aggregate volume is known. The approximation is `1 - e^(-lambda·TTL)`, where lambda is requests per second and TTL is the cache entry's time to live. In Python, with the TTL in seconds:

```python
import math

def approx_hit_rate(requests_per_second, ttl_seconds):
    return 1 - math.exp(-requests_per_second * ttl_seconds)
```

The output is an approximation and not a measurement.